A managed configuration that connects Claude Desktop on 3P (third-party inference) to Amazon Bedrock has three requirements. It provides exactly one credential source, for example `inferenceBedrockProfile` for a named AWS profile or `inferenceBedrockBearerToken` for a static token. It supplies an AWS region, such as `us-west-2`. And it names Amazon Bedrock as the provider, which is done by giving the value `bedrock` to the key `inferenceProvider`.